**Why automatic cleanup on `invalid_grant` is risky**

A cleanup job that unlinks customers and erases their tokens whenever a refresh returns `invalid_grant` can discard a token that would recover. In Linked billing, a Claude Platform OAuth beta feature, one cause of that error is temporary, and the response from `auth.claude.com` won't reveal it. Anthropic support or, where you have one, your Anthropic account team can confirm it. In that case you stop sending the refresh token, keep it, and don't unlink, since it becomes usable again afterward. The cause is a suspended customer organization.